**Q: I want a timeline of when a Grafana alert changed state. I've been passing millisecond timestamps like I do for annotations, so the history endpoint should take those too, right?**

It doesn't. Grafana's alert state-change history endpoint, `GET /api/v1/rules/history`, takes `from` and `to` in unix seconds, per the endpoint reference in the grafana-api skill of the grafana plugin (anthropics/claude-tag-plugins). `GET /api/annotations` does use millisecond epoch, but time units are not uniform across Grafana's endpoints.

Besides the time range, the history endpoint accepts `ruleUID` and `labels_<name>`, where `<name>` stands for the name of a label. A request for one rule looks like this:

```
GET /api/v1/rules/history?from=<unix s>&to=<unix s>&ruleUID=<uid>
```